The operations lead for a recipe-planning app wants an unattended job that checks its Access Transparency events for tampering. Her scheduler template normally passes credentials as command-line arguments or points to a secrets file.

Neither works with `axt-verify`, Anthropic's open-source verifier for the Access Transparency transparency log (beta). It reads the Compliance Access Key only from the `ANTHROPIC_COMPLIANCE_ACCESS_KEY` environment variable, never from a flag or a file. The command to schedule is `run`, with the organization UUID in `--org` and a state file path in `--state`:

```bash
export ANTHROPIC_COMPLIANCE_ACCESS_KEY="<your Compliance Access Key>"
axt-verify --org 25f6429a-3293-49bf-afed-cb312911554b \
  --state /var/lib/axt-verify/25f6429a-3293-49bf-afed-cb312911554b.state \
  run
```

She replaces the example UUID with her own from the Claude Console. The state file holds the checkpoint and progress that the next run starts from. The job should run at least daily, and an hourly schedule is reasonable.